Anthropic's July 2026 best practices for code migrations with Claude Code include two points on time and work tracking. The first is to front-load the human hours: the rulebook, which sets out how code is translated, and the stress test of those rules are the most time-consuming parts, and everything after is mostly queues burning down. The second is to make the work queue mechanical and resumable, with done meaning "the output file exists on disk."